**How sec-default guards tools in Claude Code**

sec-default is a mod built into Claude Code. A mod is a plugin whose hooks module hooks the engine's events. Plugins a person installs run in the `user` tier, below the organization's `prepend` tier and above its `append` tier. sec-default sits outermost and limits what the user tier can do to tools.

Ownership of a registered tool is settled at `tool.list` and `tool.offer`. Each entry's `registeredBy` says which plugin registered it. If that plugin is in `prepend` or `append`, or its id is turned on in managed `enabledPlugins`, the tool is listed as the organization's tiers listed it, whatever its name, and a person's plugin can neither remove nor reword it. For a tool listed by name alone, ownership is read off `mcp__<plugin>__<tool>`.

Listing is enforced again at call time. On `tool.call`, `tool.run` and `prompt.submit`, a call of a registered tool that the `tool.list` row left out of the engine's newest raise is refused, whoever makes it. Two reasons are given: a loop can hold an older tool pool, and the plugin's own `tool.call` hook answers ahead of the permission check.

The model's other calls pass and are remembered until they are allowed or until the person's next prompt. A `user`-tier `$.tool.call` or `$.mcp.call` that repeats a remembered call is refused, as is one that writes or names a settings file or writes a listed mod. Such a plugin's Write, Edit or NotebookEdit is looked at again at `tool.run`.

At `tool.judge`, a person's plugin may only tighten the verdict. The single exception is its allow of a call it made itself.